**The appended-assistant form of a `fallback_credit_token` retry**

The appended-assistant form is one of the ways to redeem a `fallback_credit_token`, the beta Claude API token returned in a refusal's `stop_details`. The retry resends the same request body and adds one `assistant` message. That message holds the partial text, with trailing whitespace stripped from the final text block, along with the paired server-tool blocks that streamed before the refusal. Requests that set `output_format` or force `tool_choice` cannot use this form. If the fallback model normally disallows assistant-turn prefill, the token authorizes that single prefill.